Students in Gabriel's online chess academy keep asking in class whether the lesson is being saved right now. He would like a badge on screen that changes by itself whenever the coach starts, holds or ends the capture.

His app uses the Zoom Video SDK for Web, which reports such changes through the `recording-change` event on the `client` object. The event's `payload.state` is 'Recording', 'Paused' or 'Stopped'. The Zoom plugin's cloud recording guide, in Anthropic's knowledge-work-plugins repository, uses those states to show a recording indicator, show a paused indicator or hide the indicator:

```javascript
client.on('recording-change', (payload) => {
  const { state } = payload;

  switch (state) {
    case 'Recording':
      showRecordingIndicator();
      break;
    case 'Paused':
      showPausedIndicator();
      break;
    case 'Stopped':
      hideRecordingIndicator();
      break;
  }
});
```

Gabriel writes the three indicator functions so that they draw, change or remove his badge.